The message "Projects isn't available for organizations with a custom data retention period" can appear when the **Project coordinator** setting is turned on in organization settings. It means that the organization's custom data retention setting is one of those that rule out Projects. Retention isn't the only such condition: having HIPAA enabled, Zero Data Retention, or customer-managed encryption keys (CMEK) also puts an organization among those without access. The feature these conditions block is the public beta version of Claude Code Projects, in which Claude starts and coordinates parallel threads from a single project conversation.